**I maintain our usage dashboard on the Claude Enterprise Analytics API. What makes a chat in Chat and Cowork unified show up as a session now?**

The Claude Enterprise Analytics API now counts such a chat as a session on each UTC day that Claude does at least one of these things in it: successfully runs a Bash command, creates a file, or edits a file. The count is per day and uses UTC. A chat in which Claude edits files on three different UTC days therefore counts as a session on each of those three days. Anthropic is rolling this change out gradually.